How large should a conversation grow before it gets condensed? A developer of a language-learning app asks this about a Claude API agent that labels learners' error reports.

Compaction is the lever, and it fires when input reaches a chosen token count. Anthropic tried two triggers on Claude Sonnet 5 on August 19, 2026, with prompt caching and input trimming on:

- On a 20-issue triage job, the trigger was 50,000 input tokens. Compaction ran once, near the end of each run, and cost 7% less than the $0.42 USD baseline with no lever. Changes under 10% counted as no change.
- On the long variant, the trigger was 80,000 input tokens, and cost was 32% below the $1.09 USD baseline.

If the app's sessions reach the trigger only as they finish, they resemble the first job. The measured saving came on the long one.